The `reply` tool of the fakechat plugin for Claude Code sends a message to the plugin's browser UI. It takes `text`, along with two optional parameters. One is `reply_to`, which holds a message ID. The other is `files`, which takes an absolute path and is listed with a size of 50MB. An attachment shows up under the message text as `[filename]`.